Mei is planning notification routing for a large retailer. Her draft gives each of 40 internal teams its own receiving URL for Claude API organization events, and she assumes she can make room by switching off the ones that are idle.

That plan exceeds a limit. In the Claude API, an organization can have at most 32 organization webhook endpoints, the HTTPS URLs registered with `POST /v1/organizations/webhooks` to receive event deliveries. Enabled and disabled endpoints both count toward the 32, so switching one off does not free a slot.

Mei can fit under the cap by letting teams share endpoints, since each endpoint's `enabled_events` array can list several event types. The feature is in beta, needs the header `anthropic-beta: webhooks-2026-10-07`, must be turned on for her organization by Anthropic, and is unavailable with HIPAA readiness enabled.